PR Steward is one of two new agents in Claude Ship, Anthropic's pull request product for GitHub repositories, and was in public beta when Claude Ship was announced on November 23, 2026. It works on failing checks, merge conflicts and review feedback on pull requests. Anthropic says that PR Steward is designed not to approve or merge pull requests.